# Worked Example: Receivables Work with Legistry and Claude

This example follows the managing director of a German GmbH who uses the Legistry connector from the Claude marketplace. Each step relies on behavior that Legistry's listing describes.

**Step 1: Looking at the books.** She asks which invoices remain unpaid. The connector lets Claude view open invoices, and on the bookkeeping side it can view accounts, account sheets (Kontoblätter), item lists, open items, bank accounts and payments. These are read operations, and the listing says that Claude calls read-only tools without asking.

**Step 2: Recording money received.** A bank statement shows that one customer has paid. Claude can record payments from bank statements. Recording one alters the books, so Claude requests her permission first, as the listing says it does before every change.

**Step 3: Chasing a late payer.** Another invoice is still open, and she wants a Mahnung, a dunning notice. Creating dunning notices is among the listed capabilities, and the tool list includes `create_mahnung`. Again her approval comes first.

**Step 4: Billing new work.** She asks for a new invoice. Claude can issue both invoices and credit notes, and the tools include `create_rechnung` (Rechnung means invoice). Issuing an invoice is one of the listing's own examples of a change that needs permission.

**Step 5: Reaching a limit.** Finally she asks Claude to pay a supplier. The connector cannot do this: Legistry executes no bank transfers, and payments are captured only as bookings from bank statements. The payment can enter the books once it appears on a statement.